**Kept, converted or cut: report elements under the Clinical Trial Forecast copy editor**

The prompt `clinical-trial-forecast/prompts/copyedit_section.md` in Anthropic's anthropics/life-sciences repository tells Claude how to treat each kind of element when it copy-edits part of a clinical trial forecast report. The treatments differ considerably.

| Element | Treatment |
|---|---|
| Headings and heading levels | Kept. |
| Figures and captions | Kept; a figure is never dropped, even to meet a word ceiling. |
| Equations (`$$ … $$`) | Kept. |
| "Key findings" bullets | Kept, each rewritten as a full sentence of 18–30 words with its number and reason. |
| More than three comparable numbers in one paragraph | Moved into a table, leaving prose for the argument. |
| Tables | Kept, each followed by a short paragraph on what the rows contribute and why they carry their weight. |
| Standard trade terms | Used without explanation. |

The last row reflects the intended reader, who has a pharma development or biostatistics modelling background. For that reader, expressions such as responder difference in percentage points, attenuation, tetrachoric correlation, mixture prior and Monte Carlo interval are expected and go unexplained.

Tables are treated differently when the input runs past the word ceiling set for its part of the report. They may then be shortened to their load-bearing rows, although a table that grounds a load-bearing step of the forecast may never be dropped. In the same situation, restatements and background are removed, and subsections on parameters that shift the estimate by under roughly 2 percentage points are folded into one short subsection. Headline numbers and the citations that anchor them remain regardless.